A rejected idea with no recorded reason tends to be argued over again. Claude API cost reviews prevent this by writing down every lever that was intentionally passed over and why. For example, the Batch API is skipped when a user is waiting on the response, and a lever may be dropped because the platform doesn't offer it. That record sits beside the scope, quality bar, baseline, token profile and chosen levers with their measured expectations, in the deliverable that `/claude-api cost-optimize` calls the cost profile and plan.